**Describing structured data for tools and structured outputs in Ruby**

A Ruby developer working with Claude may need to describe the shape of some data, either for a tool or for structured outputs. The Anthropic Ruby SDK handles both cases with input schemas, which are structured data classes written in Ruby. To create one, define a class that inherits from `Anthropic::BaseModel` and list its named, typed fields.

```ruby
class Airport < Anthropic::BaseModel
  required :code, String
  required :name, String
end
```